**Giving a Zoom RTMS bot more chances to reconnect**

Five attempts instead of three is the example adjustment offered for a Zoom Real-Time Media Streams (RTMS) bot that reconnects several times and then quits. In the example code, the bot quits at this condition:

```javascript
if (this.reconnectionAttempt > this.config.reconnect_max_attempts) {
```

On a slow network, a longer base wait between tries is suggested as well. The RTMS Bot guide in the partner-built Zoom plugin names the settings to raise: `reconnect_max_attempts` for the number of tries and `reconnect_base_delay_ms` for the delay.